**Decision guide: Skill, prompt, Project or subagent?**

These recommendations come from Anthropic's guide "Skills explained" (March 5, 2026). A Skill is a folder of instructions, scripts and resources that Claude loads when it is relevant to a task.

**Is the instruction needed once or repeatedly?** Prompts are reactive and ephemeral, so they suit one-time instructions, immediate context and conversational back-and-forth. A procedure or expertise that will be needed again belongs in a Skill, which persists across conversations and is proactive, meaning Claude knows when to apply it. In combination, the Skill holds the foundational expertise and the prompt adds context and refinement for the task at hand.

**Is it background knowledge or a procedure?** Use a Project for context that should inform every conversation about a specific initiative, since its reference material is static and always loaded. Use a Skill for procedural knowledge and executable code that should activate only when relevant, which saves the context window. When both are wanted, the guide's example is a "Product Development" project containing product specs and user research, plus Skills for creating technical documentation and analyzing user feedback data.

**Is it a shared capability or an independent worker?** Skills resemble training materials: any Claude instance can load them, and they make Claude better at specific tasks in all conversations. Subagents resemble specialized employees. Each is a complete, self-contained agent with its own context and tool permissions, handling a particular workflow independently.

**Does the worker need specialized expertise?** In that case the guide suggests using both. A code-review subagent can draw on Skills for language-specific best practices, keeping its independence while gaining portable expertise.